When a library or service can't verify ES256, Anthropic can sign the app's Sign in with Claude (beta) ID tokens with RS256 instead. Someone holding the Admin role in the Claude Console organization makes the change: from the OAuth apps page they open the app, and on its **Settings** tab they pick **RS256** under **ID token signing algorithm**, then click **Save changes**. Returning to the default means setting that field to **ES256**.